**Custom Agent Skills**

Custom Skills are Agent Skills that developers build themselves for use with Claude, carrying domain-specific expertise. They exist alongside the pre-built Skills that Anthropic provides in the Claude API, which are PowerPoint (`pptx`), Excel (`xlsx`), Word (`docx`), and PDF (`pdf`). Examples of building your own are in the Agent Skills Cookbook, available at https://platform.claude.com/cookbook/skills-notebooks-01-skills-introduction.